A production controller compares shop-floor output with the ERP, the plant's business records system, and gets a count of work orders that disagree. He cannot tell whether to worry.

Anthropic's Claude for Manufacturing plugin addresses this in its shared file `absent-is-not-zero.md`, which calls a bare count such as "35 mismatches found" true and useless. The file offers a made-up example of a better report:

> "Production and the ERP agree on 412 of 447 work orders. The other 35 are all from 1–3 September, which the production export does not cover yet — so this is a window gap, not a data problem. Re-run after tonight's export."

The illustration says how many orders agree, traces the remainder to dates that the export does not yet cover, and gives the next step.